The `web_search` tool turns on web search for a Claude Messages API request (`/v1/messages`) when you add it to the request's `tools`. Configuration lives on that same tool entry. Settings such as `max_uses`, the domain lists and `user_location` are all placed on the `web_search` tool definition.